**Q:** I thought built-in tools in Claude Managed Agents were strictly on or off. Is there anything in between, say for `bash`?

**A:** There is. In Claude Managed Agents (beta), each entry in the `configs` array of `agent_toolset_20260401` can set a `permission_policy` in addition to `enabled`. The policy determines how calls to that tool are handled, in one of three ways: they run without confirmation, they require confirmation, or they go to the server, which evaluates each call. Because the field sits on the entry, a policy on your `bash` entry governs `bash` calls.

The field's spelling depends on the SDK: it is `permissionPolicy` in Java and PHP, and `PermissionPolicy` in C# and Go.